# Tracing one Claude Tag domain entry through three updates

This exercise uses the Anthropic Python SDK with the Claude Tag API (beta, Claude Enterprise organizations only). A domain entry pairs `match`, the lists that select requests, with `action`, which is allow or block. The entry below starts as an allow entry with `methods` of `GET` and `HEAD` and a single path pattern, `^/docs/`. Predict the stored state after each request.

**Update 1** sends only `match={"methods": ["GET", "HEAD", "OPTIONS"]}`.
The entry now lists three methods. The path pattern and the allow action stay as they were: an update may carry `match`, `action`, or both, and omitted fields hold their values, including those nested in `match`. Had the request sent `["OPTIONS"]` alone, `GET` and `HEAD` would be gone, because a list in an update overwrites the stored one and is never merged into it.

**Update 2** sends only `action={"type": "block"}`.
The request fails with `400`, and the response has no error code. Changing between allow and block, in either direction, is the one case where omission is refused: `ports`, `methods`, and `path_patterns` have to travel with the new `action`.

**Update 3** supplies all three fields:

```python
client = anthropic.Anthropic()

domain = client.beta.organization.claude_tag.bundles.domains.update(
    "apr_01Tk7mWb4XcQ9dF2yLs8Vn3e",
    bundle_id="capp_011CZkZjLP1cWxj5EtMmdgbq",
    match={"ports": None, "methods": None, "path_patterns": None},
    action={"type": "block"},
)

print(domain.action.type)
```

Here `None` counts as sending each field, so the switch is accepted. The result is a block entry covering every request to the entry's hosts, no longer only those under `/docs/`. The hosts are unchanged, since the request never mentioned them.